**Drafting an email to our Anthropic account team before we start ZDR on Amazon Bedrock. What belongs in it?**

Include two pieces of information and two questions. Tell them which AWS accounts you plan to use, and which of those accounts serve Claude Fable. Then ask whether your company can offer zero data retention (ZDR) to its end customers, and whether any terms that you accepted earlier cover it.

Send the message before the setup begins. For any account that serves Claude Fable, wait for the team's answer before you opt that account in. If you think AWS may already have turned on ZDR for some of your accounts, ask which ones have it, because those accounts don't need to opt in.